The month-end close checklist in the `close-management` skill of Anthropic's finance plugin (knowledge-work-plugins repository) is divided into six stages. A pre-close phase occupies the last 2-3 business days of the month. Five close days follow, labeled T+1 through T+5, where T+1 means the first business day after month-end. The soft close, when all journal entries are finalized, comes on T+4. The hard close, when the financial statements are finalized, comes on T+5.